**`rejected` versus empty on a customer's user profile**

`rejected` is the value that normally signals Anthropic declined a user profile your platform marked for Enterprise Frontier Safeguards (EFS). An empty value, whether `null`, `None` in Python and Rust, `nil` in Ruby or `Optional.empty()` in Java, can't be read as either a decline or the absence of one. It appears for an unmarked customer, or for an organization not set up for programs. The Claude API field holding these values is `programs.efs` (C# and Go: `Programs.Efs`).